Several staff at an architecture practice have asked the IT director to switch on a newly available Claude feature. Before he does, he has one question: does the data arrangement the practice already has for its coding tool extend to this feature as well?

It does not. The practice is a Claude Enterprise organization with Zero Data Retention (ZDR) for Claude Code, the feature is artifacts, and Anthropic's Claude changelog states that ZDR doesn't cover artifacts. For that reason Anthropic advises such organizations to check that artifacts fit their data policies before turning them on. Nothing changes while the director does that check, because artifacts stay off by default. If they fit, an Owner, which may be the director or a colleague holding that role, turns them on in Organization settings > Artifacts for chat and Claude Cowork on desktop.